A patent entered without a grant date, or a trademark without a registration date, is missing what deadline computation needs. When building the portfolio register for the IP Counsel plugin (`ip-legal`), Claude is directed to take three actions for such an asset: keep `next_deadlines` empty, add a note in `notes`, and report the asset as `unknown` in the summary shown after initialisation. These instructions are part of the `/ip-legal:portfolio` skill in Anthropic's claude-for-legal repository.